**Q: Does `ant` give any warning when it uses an environment key in place of my login? My script captures only stdout and I saw nothing.**

It does, but on the stream that your script isn't capturing. When an exported `ANTHROPIC_API_KEY` or `ANTHROPIC_AUTH_TOKEN` overrides a login profile, Anthropic's `ant` CLI says so in a note on stderr. You can also ask directly:

```sh
ant auth status
```

That command shows which credential source won. It reports status only, so don't script against its exit code as a health check.

Either variable overrides every profile, apart from one passed with `--profile` on `ant` 2.17.0 or later. If the status shows the variable winning, unset it. An empty value still takes precedence over the profile.